**Q: I mounted `calc.py` on a Claude Managed Agents session and told the agent to edit it in place. Why can't it change the file, and where should the fixed version go?**

Mounted files land under `/mnt/session/uploads/<mount_path>`, and that location is read-only. A file mounted with `"mount_path": "calc.py"` appears at `/mnt/session/uploads/calc.py`, where the agent can read it but cannot edit it. The agent has to copy it into a writable directory first, such as `/mnt/user` or `/tmp`, and work on the copy.

Anything you want to retrieve later goes in `/mnt/session/outputs/`. You can spell this out in the task text, for example: "Copy calc.py into /mnt/user, iterate until every test passes, then write the final calc.py to /mnt/session/outputs/calc.py."